**Wrapping an existing function for the tool runner**

Say your TypeScript code already has `getWeather(city)` and you want Claude to be able to request it. With the Claude SDK's tool runner, a beta feature that handles tool calls and results internally, one object covers it. Name and describe the tool, declare `city` as a string through `z.object` under the camel-case key `inputSchema`, and call your function from `run`. The `z` comes from `zod`, a schema library needed at 3.25.0 or later. That object is the argument to `betaZodTool`:

```typescript
import { z } from "zod";
import { betaZodTool } from "@anthropic-ai/sdk/helpers/beta/zod";

const weatherTool = betaZodTool({
  name: "get_weather",
  description: "Get today's current weather for a city.",
  inputSchema: z.object({ city: z.string().describe("The city to check") }),
  run: async ({ city }) => getWeather(city),
});
```